Where does a PHP client get its credentials when the constructor receives nothing? In the Anthropic PHP SDK, used for Claude Managed Agents, the line `$client = new Client();` (with `Client` imported from `Anthropic\Client`) looks to the environment. A developer can set an API key variable, set an auth token variable, or log in through the `ant` CLI. By name, these options are `ANTHROPIC_API_KEY`, `ANTHROPIC_AUTH_TOKEN`, and a profile from this command:

```bash
ant auth login
```